**Six mistaken assumptions about Enterprise Frontier Safeguards on Claude Platform on AWS**

Each belief below leads to a setup error with Enterprise Frontier Safeguards (EFS), which is in beta.

**"We can convert our Legacy ZDR workspace."** With a Legacy Zero Data Retention (ZDR) arrangement, the EFS card reads **Ineligible** for an existing **Legacy ZDR** workspace. Create a new workspace, select the card during creation, and leave traffic on the existing workspaces until the setup check is finished.

**"Data reaches our bucket as soon as we save."** Until the selection takes effect, Sealed Safety Data might go to Anthropic-managed storage, even for a new workspace or under Legacy ZDR. Watch for the first new object under `slab/` or `safeguards-data/slab/`, and send only test requests with no sensitive data until 10 minutes after it.

**"One storage setting covers everything."** There are two, and both need your bucket. **Sealed Safety Data storage** holds prompts, responses and model reasoning encrypted in Anthropic's format, unreadable to your team. **Safety Case and Transcript storage** holds what your team reads.

**"We can try our own key and remove it."** A created and registered customer-managed key, once selected under **Encryption key** and saved, is attached permanently. It also turns off some features.

**"The Compliance API can wait."** Check its toggle on the Compliance page before sending requests, and keep it on. Requests sent while it's off might lack a Transcript even after you enable it.

**"Access Transparency is a separate choice."** This record of Anthropic personnel access turns on with EFS unless it's already on, and it can't be turned off. With the Compliance API off it can't turn on, and Anthropic refuses the save.